The IP allowlist (beta) signals a block differently to software and to people. API requests to covered endpoints are rejected when they come from an address outside the Claude organization's list. The Messages API, for instance, answers with a 403 `permission_error` carrying this message:

```
Your IP address isn't in this organization's allowed range.
```

A person connecting from a disallowed address gets a page instead, titled **Your current network can't access this organization**.